The technical lead for a furniture maker's dealer portal is planning video calls between dealers and sales staff. He wants each call to appear within the portal's own pages, arranged to suit the team's design, and his engineers prefer asynchronous calls that return Promises. Which Zoom option fits?

According to the Component View (React) example in the Zoom plugin for Claude, the answer is Component View in the Zoom Meeting SDK for Web. The example says to use it when a developer wants an embeddable meeting experience inside their own UI, Promise-based APIs and more layout control. His three wishes match those conditions one for one.

To proceed, his team can open the example at `partner-built/zoom-plugin/skills/meeting-sdk/web/examples/component-view-react.md` in Anthropic's knowledge-work-plugins GitHub repository, then read `../component-view/SKILL.md`, which the example names for the full integration and event patterns.